**I assume that once I connect Configure Memory, Configure gets a copy of my Claude conversations. Is that right?**

No, according to the Configure Memory listing in the Claude marketplace. The listing says Configure, the portable memory service behind the plugin, only gets what the plugin's actions send. That means three things: the facts you ask Claude to save, the words Claude searches for, and the memories you ask it to delete. The listing states that Configure "never receives your conversations or Claude's own memory." Search words are on the list of what gets sent, so when Claude looks something up in your Configure profile, Configure does receive the terms it searched for.